**Q: Whose contact details go in a protocol built on the FDA/NIH template in the clinical-trial-protocol skill?**

Section 10.1.5, "Key Roles and Study Governance", calls for two people: the Principal Investigator and the Medical Monitor. The template, `FDA-Clinical-Protocol-Template.md` in Anthropic's anthropics/healthcare GitHub repository, lays them out side by side and asks for the same fields for each:

- Name, degree and title
- Institution name
- Address
- Phone number
- Email

Both entries are needed, so giving only the Principal Investigator's details leaves Section 10.1.5 incomplete.